Adaeze, a data engineer, keeps hitting an odd failure while using Claude Code in her terminal. Her company moved off Claude Enterprise, and the CLI now runs on a cloud provider. She typed a feedback command days ago, assumed someone had received it, and has heard nothing back.

For Claude Code CLI problems on a cloud provider, running `/feedback` is the correct first step, but it doesn't transmit anything by itself. On a cloud provider, the command writes a local archive, and nothing leaves the computer until that file is sent. Adaeze's report is still on her machine. The contact for these problems is her organization's Anthropic account team, so she needs to send them the archive that `/feedback` wrote.